A bus-network assistant writes a note for every temporary detour. Most detours end within days, and the company's services, written in Ruby, Java, PHP and Rust, each need a way to clear expired notes.

The notes are memories in a Claude Managed Agents memory store (beta), which is limited to 10,000 memories, so pruning before it fills keeps room for new ones. One endpoint removes a stale or redundant memory: `DELETE /v1/memory_stores/{memory_store_id}/memories/{memory_id}`. The SDK methods are:

- Python and Ruby: `client.beta.memory_stores.memories.delete()`
- Java: `client.beta().memoryStores().memories().delete()`
- PHP: `$client->beta->memoryStores->memories->delete()`
- Rust: `client.beta().memory_stores().memories().delete()`

A Python cleanup script would call:

```python
client.beta.memory_stores.memories.delete(
    mem.id,
    memory_store_id=store.id,
)
```

Deleting a memory doesn't delete its versions, the snapshots of past changes, so the audit trail still covers removed detour notes.